The backend of a music-licensing search tool shows "All clear" as soon as its first call to `auth.claude.com` succeeds, on the theory that a duplicate link would have been rejected there. It also has a parser waiting to pull the conflicting profile out of any error message.

Neither idea works with linked billing, a beta feature of Claude Platform OAuth. The first call, the pushed authorization request, succeeds even when the organization or the user profile already has a connection, so `user_profile_already_linked` can't be caught early. It shows up later, on the redirect URI or from the code exchange at the token endpoint.

The error also leaves out the name of the profile that holds the connection. When the organization is the one already connected, the developer looks for a **Linked** profile of that customer at platform.claude.com/customers/user-profiles.